Product and pricing updates reach the agents of Anthropic Japan business development representative Shahboz Ibragimov in two steps. First, Claude posts a morning brief covering those updates. Second, one agent reads the brief and makes whatever edits are needed in the shared knowledge base that the whole fleet uses. The fleet is called the Nakama, and the agent that performs this second step is the Nakama coordinator.